So that Claude could see plant sensor readings, operating manuals and procedures, and business data in SAP and Salesforce, one roofing company linked it to those systems with two techniques: the Model Context Protocol, abbreviated MCP, and Retrieval Augmented Generation, abbreviated RAG. The manuals and procedures are kept in SharePoint libraries. The company is TAMKO Building Products, and its CEO David Humphreys described the setup to Anthropic.